Beekeeping clubs have asked to pay for their own use of a hive-inspection log summarizer, and its developer wants a checklist of what stands between a working prototype and a sign-up link that any club can use.

The fit on Claude Platform is a Linked billing app (beta), where customers link their organizations and are charged for the requests billed to them. The route runs in this order. A new app begins in testing, where only test users named by the developer can link. The developer then proves the app's domain and publishes it, and Anthropic reviews it; an organization that Anthropic invoices for API usage skips the review. The app is live only when the OAuth apps page in the Claude Console shows **Active**. From then on, any eligible customer can link an organization, so that is when the clubs get the link.